Directory sync (SCIM) in Claude Enterprise automates both provisioning and group structure. When people change teams in the company directory, Claude follows the change. Provided the directory is already accurate, sync keeps Claude groups matched to it with no manual upkeep. This matters for the rest of a rollout because a control is only as accurate as the membership list underneath it.